**Why a Claude Code plugin can't replace `git` or `ls`**

When Claude runs `git` or `ls` through the Bash tool in Claude Code, an enabled plugin can't substitute its own program for that system command. The reason is search order: the user's own `PATH` entries come first, and plugin-supplied executables follow them. An author who wants a bundled executable to be found by name should avoid reusing a system command's name for files in the plugin's root `bin/` directory.